An agent that edits or drops `thinking` blocks because "thinking is supposed to be off" is mishandling them if it runs on Claude Sonnet 5.5 with `{"type": "between_tools"}`. The correct treatment on the Claude API is to return them exactly as received, with the rest of the turn. What they contain is summary text from the notes Claude wrote between one tool call and the next. Anthropic's name for those notes is progress updates, and `"between_tools"` turns off thinking before the response without stopping them.